HTTP and WebSockets are among the transports over which a Model Context Protocol (MCP) client and server can connect, along with various other network protocols. They are alternatives to standard input/output, which is used in the most common setup where client and server share a machine. As an illustration, an application server can hold an MCP client that talks both ways with an MCP server for GitHub over WebSockets.